The web fetch tool on Claude Platform poses data exfiltration risks when it is enabled in an environment where Claude processes untrusted input alongside sensitive data. Built-in safeguards limit which URLs Claude can fetch, yet residual risk remains and deserves careful consideration. The tool should be used only in trusted environments or when the data being handled is non-sensitive.